An analytics team brings its data-migration agent back after a freeze and sends it nothing. Later, a session shows fresh activity that nobody requested.

A likely cause on a self-hosted Claude Managed Agents server is a workflow run. After an unpause, the agent's own sessions normally wait for a message or for the answer to an open call. If one of a session's workflow runs ends after the unpause, however, the agent can start a turn with no message. Reaching its time limit is one way a run ends, and time spent paused counts toward that limit.

To prevent the surprise turn, act before unpausing. End each session's runs, then wait until they have left the list of open runs. Send the unpause request only after they are gone from that list.